**Q: So I've got a Zoom meeting embedded in my page and I'd like to show a little status badge. How do I know whether it's connected, and if it drops, can I find out why?**

Listen for `connection-change`. In Zoom Meeting SDK Web Component View (`ZoomMtgEmbedded`), this event hands your callback a payload whose `state` field is one of four values: 'Connecting', 'Connected', 'Reconnecting' or 'Closed'. For the cause of a closed connection, the example in the partner-built Zoom plugin's Component View skill (anthropics/knowledge-work-plugins) reads `payload.reason`, and it does so only when the state is 'Closed'.

```javascript
client.on('connection-change', (payload) => {
  console.log('Connection state:', payload.state);

  if (payload.state === 'Closed') {
    console.log('Reason:', payload.reason);
  }
});
```